**How to confirm OAuth sign-in through an MCP tunnel in Claude Enterprise**

An MCP tunnel lets Claude reach an MCP server on a tunnel hostname under `tunnel.anthropic.com`. When that server uses OAuth and its authorization server (your identity provider) is private or blocks Anthropic, Claude's calls to the authorization server go through the tunnel as well. After that setup is finished and an Owner has added the MCP server's connector, run this check.

1. **Pick a suitable device.** Use one that can reach the authorization endpoint, which is the sign-in URL, such as `https://sso.example.corp/authorize`. The member's browser calls this endpoint, so it has to be either public or on a corporate network that the device is on.
2. **Connect the connector.** In claude.ai, open your own connector settings and connect the MCP server's connector from there.
3. **Complete the OAuth flow.** Sign in, and then approve access.
4. **Read the result.** The connector shows as connected in claude.ai when sign-in through the tunnel works.

Step 1 follows from how a sign-in is divided between two callers. Claude calls the metadata, the token endpoint, and any dynamic client registration endpoint, and each of these must be public or on a tunnel hostname. The browser handles the authorization endpoint and cannot use a tunnel hostname, since those hostnames accept connections only from Claude. If the sign-in URL lives on the corporate network, a laptop that is off that network is the wrong machine for the test.